**Measurement points for Claude directory metrics**

Claude directory server metrics (beta) are collected at two places. Anthropic's HTTP connector proxy measures tool call totals, error rates and latency. The MCP message stream, which spans both the HTTP transport and the legacy WebSocket transport, supplies the Used a tool count and the directory rank. A server that users reach only over legacy WebSocket therefore has a Used a tool count and a rank, but no tool call totals, error rates or latency data.